**Getting a course correction without handing off the task**

Suppose a fast, inexpensive Claude model is halfway through a job and needs a better strategy. Claude Platform lets that model, called the executor, pause to ask a more intelligent model, called the advisor, for direction while generation is still under way. What comes back is a plan or a correction based on the advisor's reading of the conversation. The advisor does not take over, since the executor picks the work up again afterward. This arrangement is the advisor tool, a beta feature.